**Q: My understanding is that the dependency-updater subagent from the claude-code-setup plugin bumps every package in one go. Did I get that right?**

That isn't how the template describes it. In the plugin's claude-automation-recommender skill, dependency-updater is a subagent (a specialized Claude instance with its own tools) for safe dependency updates, and it updates dependencies incrementally, with testing.

The skill recommends it on any of three signals. Dependencies are outdated, which shows when `npm outdated` has results. Security advisories exist, which shows as `npm audit` warnings. Or packages are a major version behind, with significant version gaps. The template runs on the sonnet model and gives the agent Read, Write, Bash and Grep.